**Two tasks in one repository without collisions**

Aiko wants a bug fix and a refactor done at the same time in one git repository. Her habit is to clone it twice so that the edits cannot overwrite each other.

Claude Code background sessions handle this separation. A session dispatched from agent view (the research-preview screen opened with `claude agents`) or started with `claude --bg` begins in her working directory. Before editing files, Claude moves it into an isolated git worktree, a separate working directory, under `.claude/worktrees/`. Parallel sessions can read the same checkout while each writes to its own. From then on, Claude Code enforces worktree isolation for the session and any subagents it spawns.

There are exceptions. Isolation can be turned off with `worktree.bgIsolation`, and Claude skips it in certain cases, such as a session moved to the background with `←` or `/background`.